`openshell policy update ... --wait` prints `Timeout waiting for policy version N to load` and exits 124 when the target sandbox is stopped. In the claude-quickstarts `openshell/` demo, a session's NVIDIA OpenShell sandbox is stopped from about 60s after the agent's last turn. The timeout does not lose the change: it is saved and loads at the sandbox's next start. The demo's runbook recommends leaving `--wait` off unless a worker is up.